**Getting a finished design out of Canva via Claude: what's available?**

Three export tools come with the Canva connector for Claude:

```
export-design
get-export-formats
get-design-export-status
```

As the names indicate, `export-design` is the tool for the export itself, `get-export-formats` concerns the formats for export, and `get-design-export-status` concerns the status of an export. Exporting is also one of the four actions in the connector's one-line description in the Claude marketplace, which reads "Search, create, autofill, and export Canva designs." These three tools are part of a set of 17 that the connector provides.